Claude Fable 5.2 starts out off on Enterprise plans and stays off until an admin enables it. An automatic change follows seven days after launch. Every role that has any Fable model enabled gains Fable 5.2, and any default set to a Fable model switches to Fable 5.2. An admin can prevent this by opting out first.